# Review: draft project instructions for a Claude Code project

Project instructions are the brief sent to each new thread in a Claude Code project (Projects, in public beta on Pro, Max, Ultra, Team, and Enterprise plans). This draft targets cloud threads, meaning threads that run as cloud sessions.

```text
1. The hooks and permission rules in .claude/settings.json will guard your tool calls.
2. If you need billing-lib, add it to yourself; later threads will then have it.
3. Any repository I can view is fine to add.
4. spec.md in the Context tab always matches my local copy.
```

**Line 1** is wrong for cloud threads, which neither run hooks nor apply permission rules from a repository's `.claude/settings.json`. Approve tool calls inside the thread, or run the thread as a Remote Control session on your machine. Using the hooks requires Remote Control.

**Line 2** is half right. A thread can add `billing-lib` to itself, but a note in the thread marks it as added to that thread only, and the next thread begins without it. Since cloning happens mid-task, the library's `CLAUDE.md` also wasn't present at the thread's start. Add it to the project if every thread should have it.

**Line 3** understates the prerequisites. A repository added by a thread needs what a project repository needs: the Claude GitHub App installed on it, plus push access from your GitHub account.

**Line 4** won't stay true. Uploaded files are copies, so local edits to `spec.md` reach the project only after you upload it again and pick **Replace** when asked about the existing name.